**If transcripts_storage is refused, does safeguards_storage still attach?**

*I sent both `safeguards_storage` and `transcripts_storage` in one External Storage attach call. The transcripts bucket was refused. I assume the other half went through?*

It didn't. With Enterprise Frontier Safeguards customer-owned storage (in beta), refusal of the bucket in `transcripts_storage` produces a 400 error, and a failed check changes nothing, so `safeguards_storage` from that request stays unattached.

Your next step depends on the error. If it says storage can't be attached for transcripts yet, or the `check` is `already_registered`, contact your Anthropic account team. `transcripts_support` has handling that differs between Amazon S3 and Google Cloud Storage. For any other check, correct what its `message` describes and resend.